**Why a large Claude Code task can't be left unattended by default**

A developer who starts a big job in Claude Code and steps away will find it waiting on human approval, because approval requests come often. Each file write needs a sign-off, and so does each bash command. According to Anthropic's March 24, 2026 auto mode announcement, this is intentional and safe as a starting point. The behavior comes from Claude Code's default permissions, which were made conservative on purpose.